Two teams at an engineering firm on Claude Enterprise each scheduled a morning job. One job looks up hundreds of plugins one at a time, and the other runs validation requests. Each developer paced the job as though it had the whole allowance to itself.

The allowance is in fact shared. Get Plugin (`GET /v1/organizations/plugins/{plugin_id}`) in the Claude API's Plugins API is limited to 300 requests per minute, counted for the organization in which the key was created. When a key has no organization of its own, the count applies to the parent organization. All Plugins API `GET` requests and validation requests draw on that same 300 per minute.

Issuing each team a separate key in the same organization adds no capacity. The two developers need to keep their combined rate within 300 requests per minute, for example by running the jobs at different times.